A chat tool adds a `system` prompt on the third turn of a `claude-opus-5-6` conversation, then asks how many tokens the history holds. Instead of a number, it can receive a 400 reading "Invalid `signature` in `thinking` block. The block is bound to a different conversation." The new prompt sits ahead of thinking blocks that Claude wrote without it, so those blocks fail the prefix check, the test that what precedes a block is unchanged. On the Claude API, token counting applies that check too. Resending the identical request cannot help, since the history still contains the change.